**Comparison: app, terminal and server in a Zoom Video SDK Flutter integration**

The Flutter setup guide for the Zoom Video SDK, part of the partner-built Zoom plugin for Claude in Anthropic's knowledge-work-plugins repository, assigns work to different places. The table sets them side by side.

| Place | What happens there |
|---|---|
| Flutter project | The package is declared and the SDK is initialized. |
| Developer's terminal | The package is fetched and the app is launched on a phone. |
| Server | Short-lived session tokens are issued. |

**In the project.** The dependency is called `flutter_zoom_videosdk` and is declared with a caret in front of the version.

```yaml
dependencies:
  flutter_zoom_videosdk: ^<version>
```

Dart code then builds a `ZoomVideoSdk` instance and awaits `initSdk`. The `InitConfig` that the guide passes has two fields, a `domain` of `'zoom.us'` and `enableLog` set to `true`.

```dart
final zoom = ZoomVideoSdk();
await zoom.initSdk(InitConfig(
  domain: 'zoom.us',
  enableLog: true,
));
```

**At the terminal.** Running `flutter pub get` completes the package installation. After an Android phone has been connected over ADB (Android Debug Bridge), one command starts the app on it:

```bash
flutter run -d <device-id> --debug --no-resident
```

**On the server.** The guide's security baseline places token issuance here and says that the session tokens should be short-lived. Two further rules belong to the same baseline. The SDK secret must never be embedded in the app bundle, and every session join parameter must be validated before the SDK call.